Usage numbers received in `message_start` can be lost if code copies the cumulative usage fields from `message_delta` without checking them, because those fields are nullable. A null should leave the earlier value in place. Block content has a related hazard: state must be tracked and flushed for one block at a time using the event's `Index`, not as "everything accumulated so far". Contributors to anthropics/anthropic-sdk-csharp, the official C# SDK for the Claude API, find both rules in CLAUDE.md.